**There's a `signature_delta` at the end of each thinking block in my Claude stream. I use `display: "omitted"`, so there's no thinking text to save anyway. I can drop it, right?**

Don't drop it. In a Claude Messages API stream, a `thinking` block's final delta is a `signature_delta`, and that holds for both `display` values, `"summarized"` and `"omitted"`. Store the `signature` that it carries together with its `thinking` block, even when every `thinking_delta` for that block had an empty `thinking` string.

This matters when you continue the conversation, because you send the response's `content` back unchanged as an `assistant` message. During tool use, the `thinking` blocks in it have to be returned the way they came.